Quitting as soon as Claude replies without a tool call can strand unfinished work. If a data export was answered as running and Claude then tells the user that it is underway, a loop that exits at that reply never sends the export's outcome. The application has to check its own record of running calls, since the API doesn't report them, and keep going until none remain. The reply in question has `stop_reason: "end_turn"`, and the rule applies to async tools on the Claude Messages API.